A team lead must decide whether a finished company background document is ready to pass along or needs another round. Anthropic's financial-services repository gives a checklist for this in the success criteria of Task 1 (Company Research) of its initiating-coverage skill.

The document should meet the 6,000-8,000 word target, and the word count should be verified. All 9 required sections must be present at their target word counts. The content should provide substantive analysis and go beyond description. It should use specific examples and quantitative data, and it should cite all sources properly.

In practice the lead counts the words, confirms that the nine sections from Company Overview through Risk Assessment are there, and then reads for analysis, numbers and citations. A 5,000-word draft, or one missing its Market Opportunity section, fails the check.